# Troubleshooting: problems after turning off Claude Approvals

Claude Approvals is a GitHub pull request check that reports who still has to approve. These entries cover what can go wrong around turning it off.

## Merges are blocked after the Claude GitHub App was removed

**Cause:** someone suspended or uninstalled the Claude GitHub App, or unlinked the GitHub organization, while Approvals was still on. A required **Claude Approvals** check can then block merges. GitHub can also keep counting approving reviews that Claude left on open pull requests.

**What to do:** remove **Claude Approvals** from the required checks in every branch protection rule and every ruleset. That removal belongs before Approvals is turned off, and suspending, uninstalling or unlinking belongs after.

## Claude's approval still counts after a new push

**Cause:** GitHub requires approvals on the branch, and **Dismiss stale pull request approvals when new commits are pushed** is off. GitHub can then continue to count Claude's approving review after new commits arrive, until someone dismisses it.

**What to do:** turn that setting on wherever GitHub requires approvals, which is the first step of a shutdown. Then dismiss Claude's review in GitHub on each open pull request that it approved, which is the last step.

## A policy file merged, but Approvals is still off

**Cause:** Approvals was turned off for the whole Claude organization with **Block globally**. It stays off when a policy file such as `.claude/approvals.yml` merges later.

**What to do:** if you want Approvals back, ask someone with an Owner role or the Claude Ship Admin permission to click **Allow policy files** in the **Approve** row at **Organization settings > Claude Ship**.